**Checklist for a `400` that carries no `error_code`**

A `400` without an error code from the Claude Admin API's project tags beta calls for these checks:

* Is the request body malformed?
* Is a query parameter malformed?
* Does the request break the limit on tag keys in a request?
* Does it break the limit on tags on a project?

An ID that's missing a prefix the endpoint expects leads to the same status.